A developer budgeting a summarization job on Claude Opus 5.6 may only have numbers that were calculated for Claude Opus 5.5. Those numbers are still usable as an approximation, since both models charge identical rates: each million input tokens costs $4.00 USD and each million output tokens costs $20.00 USD. The totals can still diverge, as the two models do not necessarily use the same number of tokens.